**Annotated reading list for Claude Fable 5.2, sorted by the question being asked**

Each entry pairs a developer's question about Claude Fable 5.2 (`claude-fable-5-2`) with the Anthropic material that answers it.

*"What changes if I come from another model?"* The Claude Fable 5.2 migration guide handles two starting points: Claude Fable 5.1 and the Claude Opus models.

*"How should I write prompts for it?"* "Prompting Claude Fable 5.2" collects the behavioral differences and the prompting patterns that are particular to this model.

*"Can I rewrite the conversation history between calls?"* Read "Preserved thinking" first. Thinking blocks are the parts of a conversation that hold the model's thinking, and editing earlier turns invalidates them.

*"What do I do when a classifier refuses a request?"* "Refusals and fallback" explains how to handle classifier refusals and how to retry on another Claude model.

*"How was the model evaluated for safety?"* The system card holds the safety evaluations and deployment decisions. One card serves two models, Claude Fable 5.2 and Claude Mythos 5.2. The latter offers the same capabilities only to organizations verified through Anthropic's verification programs.

*"What instructions does it run with on claude.ai?"* The system prompt that Claude Fable 5.2 uses on claude.ai and in the Claude apps is published among the release notes of the Claude Platform documentation.

The first four entries concern how an integration is written. The last two describe how Anthropic evaluated and deploys the model.